**What does the tool runner in the Claude SDKs actually do for me?**

*I've defined a couple of custom tools for the Claude API. People keep telling me to "use the tool runner". What work does it take off my plate?*

It runs the agentic loop, meaning the repeated exchange between Claude and your tools. The tool runner is a beta helper in Anthropic's Claude SDKs. It calls the API, detects when Claude's response requests a tool, executes your matching tool function, and feeds the result back to Claude. Then it goes around again, repeating until Claude stops calling tools. You supply the tool functions, and the runner handles the calling, executing and returning that you would otherwise code by hand.